**instrument-data-to-allotrope: what the skill is**

`instrument-data-to-allotrope` is a skill in the bio-research plugin, which lives in Anthropic's GitHub repository anthropics/knowledge-work-plugins. It takes output files from laboratory instruments, in PDF, CSV, Excel or TXT form, and converts them into one of two targets: JSON in the Allotrope Simple Model (ASM) format, or a flattened two-dimensional CSV table. The skill supports auto-detection of instrument types, so the kind of instrument that produced a file can be identified from the file itself.